# Code Review: CI Login for an Organization's MCP Registry Server

A pull request adds a CI step that authenticates to the official MCP Registry (in preview) to publish `io.github.acme/weather-server`, an MCP server named under the `acme` GitHub organization.

**First revision**

```bash
mcp-publisher login github
```

*Reviewer:* This starts an interactive OAuth flow. The CLI prints a code like `ABCD-1234`, waits for someone to enter it at https://github.com/login/device and authorize the application, and only then reports "Successfully logged in". It also cannot currently grant an organization namespace. For `acme` there are two working routes: GitHub Actions, which publishes via OIDC and avoids the device-flow limitation, or a Personal Access Token (PAT) from an Owner of `acme`.

**Second revision**

```bash
mcp-publisher login github --token "${PUBLISH_TOKEN}"
```

The author notes that `PUBLISH_TOKEN` is a fine-grained PAT made earlier for a different organization, with repository permissions only.

*Reviewer:* The command is right, but the token has three problems.

1. **Wrong owner.** A fine-grained PAT is tied to one resource owner and can see only the organization it was created for. This one cannot see `acme`, so create a new token for `acme`.
2. **Missing permission.** The registry has to read the organization role. Grant **Organization permissions → Members → Read-only** on a fine-grained PAT, or the `read:org` scope on a classic PAT. A token that lacks this still publishes to the personal namespace, while organization publishing is silently unavailable.
3. **Unneeded access.** Drop the repository permissions. Neither token type needs repository scopes, because the registry never reads or writes our code.